**Injecting credentials, rewriting headers, or rerouting at the Agent Proxy**

Attaching a credential to an outgoing request, editing its headers, and steering it to a different destination are three jobs that a request hook can't do on Claude Code's self-hosted Agent Proxy. The hook, an executable named `request`, is limited to passing, blocking, or answering. Removing headers from requests is handled separately, through the environment variable `SELF_HOSTED_AGENT_PROXY_STRIP_HEADERS`.